**Q: Slack told me "You don't have permission to invite people to this channel" when I ran `/invite @Claude`. I assume I'm stuck until IT changes my role?**

Not necessarily. The message means the channel or workspace limits who can add people, but there are two other ways to get Claude Tag into the channel:

- In Slack, open **Channel details** → **Agents & apps**, select **Add**, and pick **Claude**. Some Slack versions label that area **Integrations** instead of **Agents & apps**.
- Ask someone who is allowed to add people to the channel to add Claude for you.

Once Claude is in the channel, mention `@Claude` again to see whether it reacts and replies.